Work at different trust levels should get different sessions and different profiles, says the README of the openshell-policy quickstart in Anthropic's claude-quickstarts repository. The advice concerns sessions that coordinate other agents, which the quickstart refuses just as it refuses sessions with web tools. One OpenShell sandbox, one token and one policy serve the whole session, and its sub-agents share all three.